A file name and a description of the fault turn a vague request into a useful one. Instead of "Can you fix my code?", a developer can write "There's a syntax error in my primes.py file that prevents it from running. Can you fix it?" The added detail supports Claude in finding the correct file and changing it appropriately. Writing prompts this way is called providing clear context, a best practice for the Claude API's text editor tool, `str_replace_based_edit_tool`.